**The numbers from our `/claude-api build-eval` run look suspiciously good. I want to confirm, case by case, that Claude really called the right tools. What does the report need for that?**

It needs per-case transcripts. Have the runner save the full conversation for each case as `traces/<id>_rep<k>.json`, where `<id>` identifies the case and `<k>` is the repetition number. Each file lists the turns, including tool calls and tool results, so you can read what happened behind a score.

Traces are expected in every variant, `baseline` as well as `v1`, `v2` and later ones. Where they're missing, the report offers no click-through from a case to its conversation, and you can't audit behaviour. Scores in `results.jsonl` tell you the grade and don't replace the transcript.